"Technically public" internals get weaker compatibility protection in the Anthropic Python SDK. The phrase covers pieces of the `anthropic` library that are public in a technical sense but are not intended or documented for external use. Although the package generally observes Semantic Versioning (SemVer), it may change such internals in a backward-incompatible way and publish the result as a minor version, with no major version bump.